A developer building a release assistant for a mobile game studio has a custom tool that compiles the game, and each build takes several minutes. While it runs, Claude can't answer the producer's follow-up questions, so the chat appears frozen.

Async tools on the Claude Messages API (`/v1/messages`) fit this case on supported models, such as Claude Opus 5.5 on the Claude API. Two pieces are required. First, the application answers the build call right away with a `tool_result` block whose `status` is `"running"`, which leaves the call open. Second, the request declares the wait tool in `tools`. Claude calls the wait tool when it has nothing else to do or say until a result arrives, and the application answers that call. Once the build ends, the application sends its outcome in another `tool_result` block, which ends the call.